MCP servers declared by a Claude Managed Agents agent must be explicitly allowed when the environment uses `limited`, the deny-by-default network policy. One option is `allow_mcp_servers: true`, which covers the agent's configured endpoints with no list to maintain:

```json
{ "networking": { "type": "limited", "allow_mcp_servers": true } }
```

The alternative is an `allowed_hosts` entry for every server domain. With neither in place, creating a session for that agent fails with a 400 that names the blocked hosts.